A reference librarian who codes in her spare time has a growing pile of long articles and wants one question box that answers from whichever article is relevant. Her current habit is to open the right file by hand and paste pieces into a chat.

The Claude Cookbook recipe "Multi-document agents", written by Ravi Theja and published March 2, 2024, addresses this need. It builds RAG (retrieval-augmented generation, where answers draw on retrieved text) over a large number of documents, using LlamaIndex in Python with Claude Opus 5.5 as the LLM. Its DocumentAgents concept has two layers. Every document gets its own ReAct agent, which reasons about a question and calls tools over that document. Above those agents sits a top-level retriever that chooses which agent handles each incoming query. The recipe demonstrates the design on five Wikipedia pages about cities.